# Runbook: calling Claude Models on Google Cloud (Anthropic managed) from a shell script without an SDK

A scheduled script can reach Claude Models on Google Cloud (Anthropic managed) over raw HTTP. With no SDK client involved, the script has to supply the token and the URL itself.

**1. Get a token at run time.** The credential is an access token from Application Default Credentials, Google's standard credential lookup. On a machine with the gcloud CLI, one command prints it. These tokens are short-lived, so generate one when the script needs it and don't save it to a file.

**2. Assemble the URL.** The base URL names the project, the location, and the workspace, and the Claude API path follows it.

```bash
TOKEN="$(gcloud auth application-default print-access-token)"

PROJECT="my-project-id"
WORKSPACE="wrkspc_01AbCdEf23GhIj"
BASE="https://claude.googleapis.com/v1/projects/${PROJECT}/locations/global/workspaces/${WORKSPACE}/invoke"
MESSAGES_URL="${BASE}/v1/messages"
```

This address replaces `https://api.anthropic.com`.

**3. Review the headers against the Claude API version of the script.**

| Header | On this offering |
| --- | --- |
| `Authorization: Bearer` | Send it, with the value of `TOKEN`. |
| `x-api-key` | Don't send it. |
| `anthropic-workspace-id` | Don't send it, because the workspace ID is in the URL. |
| `anthropic-version` | Same as on the Claude API. |
| `anthropic-beta` | Same as on the Claude API. |

**4. Leave the payload and parsing alone.** The request body, streaming, and the response all match the Claude API, so existing code that builds the request or reads the reply carries over.

**5. Recheck large requests.** Messages and Token Counting requests have a lower size limit here than on the Claude API. Compare the script's biggest payloads with that limit before you schedule it.